Youth soccer referees use a mobile quiz app that draws its questions from the league's rules PDF. That PDF already sits in Claude's Files API and has a file id. Even so, the Java service keeps a local copy and base64-encodes it into every request.

A document block can point at the stored file. In the Claude Java SDK, `DocumentBlockParam` is the document input type, and its builder has a source shortcut for Files API references: `DocumentBlockParam.builder().fileSource(id).build()`. The id takes the place of a `Base64PdfSource` or `UrlPdfSource` source.

```java
DocumentBlockParam doc = DocumentBlockParam.builder().fileSource(id).build();

MessageCreateParams params = MessageCreateParams.builder()
    .model("claude-opus-5-6")
    .maxTokens(16000L)
    .addUserMessageOfContentBlockParams(List.of(
        ContentBlockParam.ofDocument(doc),
        ContentBlockParam.ofText(TextBlockParam.builder()
            .text("Write five quiz questions about offside.").build())))
    .build();
```

The block is wrapped in `ContentBlockParam.ofDocument()` like any other document.